Token lifetime, measured from the `iat` claim to the `exp` claim, is where the two Microsoft Entra paths to the Claude API part ways even though their claims share a shape. On Azure Kubernetes Service (AKS) with Entra Workload Identity, tokens from the `client_credentials` grant default to a random window of 60 to 90 minutes. Tokens issued to a managed identity on VMs, VM Scale Sets, App Service, Functions or Container Apps can span up to 24 hours.